`Request too large (max 32MB)` is a Claude Code error about the byte size of a request. It means the raw request body went over the API's 32MB limit before tokenization took place. The usual causes are large pasted content, tool results, or attachments. This limit is separate from the model's context window, so the error is a different problem from `Prompt is too long`, which concerns exceeding the context window.